In the `financial-statements` skill of Anthropic's finance plugin, the income statement template breaks two groups into three lines each. Operating expenses are research & development, sales & marketing, and general & administrative. Other income (expense) consists of interest income, interest expense, and other, net. Interest expense amounts are shown in parentheses:

```
OTHER INCOME (EXPENSE)
  Interest income             $XX,XXX    $XX,XXX    $X,XXX     X.X%
  Interest expense           ($XX,XXX)  ($XX,XXX)   $X,XXX     X.X%
  Other, net                  $XX,XXX    $XX,XXX    $X,XXX     X.X%
```